**Code review: setup notes for Claude Desktop on Ubuntu laptops**

Submitted step for installing Claude Desktop (Linux, beta):

```
# The app will update itself after this
sudo apt install ~/Downloads/claude-desktop_amd64.deb
```

**Comment 1: the remark about updating is wrong.** On Linux, Claude Desktop doesn't update itself, and a downloaded .deb doesn't opt the laptop into regular package updates. The .deb is a fallback for machines that can't install through apt. Please use Anthropic's apt repository, which is the highly recommended route.

**Comment 2: consider checking the key.** Verification is optional, and it fits between downloading the key and trusting it.

Suggested replacement:

```
sudo curl -fsSLo /usr/share/keyrings/claude-desktop-archive-keyring.asc https://downloads.claude.ai/claude-desktop/key.asc
gpg --show-keys /usr/share/keyrings/claude-desktop-archive-keyring.asc
echo "deb [signed-by=/usr/share/keyrings/claude-desktop-archive-keyring.asc] https://downloads.claude.ai/claude-desktop/apt/stable stable main" | sudo tee /etc/apt/sources.list.d/claude-desktop.list
sudo apt update && sudo apt install claude-desktop
```

After the `gpg` line, confirm that the fingerprint reads `31DD DE24 DDFA B679 F42D 7BD2 BAA9 29FF 1A7E CACE` before continuing.

**Comment 3: add the follow-up steps.** Users launch Claude from the applications menu or with `claude-desktop`, then sign in. With the repository in place, `sudo apt update && sudo apt upgrade` brings new versions along with other system packages.

**Comment 4: set expectations about Linux limits.** The notes should say that computer use isn't available in Claude Desktop on Linux. They should also mention that Quick Entry, the global hotkey, works on X11, while on native Wayland it depends on the desktop's GlobalShortcuts portal.